**The `anthropic_beta_rbac_groups` data source**

The Anthropic Terraform provider, published under the source address `anthropics/anthropic` and in public beta, manages an Anthropic organization and Claude Managed Agents resources as code. One of its data sources, `anthropic_beta_rbac_groups`, reads the RBAC Groups and returns them in an attribute called `items`. That attribute is an attributes list, meaning a list whose entries are objects with named fields, and it is read-only.

Only one argument is accepted, and it is optional. `max_items` is a Number that sets the maximum number of items to fetch. When it is left unset, or when it is set to 0, the data source fetches every item.

Every entry in `items` carries the same six read-only attributes: `created_at`, `id`, `name`, `role_ids`, `source_type` and `updated_at`. Two of them identify the group. The `id` is a String holding the ID of the RBAC Group, and the `name` is a String holding its name. Names are not uniqueness-enforced, so the API does not stop two groups from having the same name.

Two more attributes record time. `created_at` gives the moment the group was created and `updated_at` the moment it was last updated. Both are Strings, and both contain timestamps in RFC 3339 format.

Because the provider is beta pre-release software, Anthropic warns that later development may bring breaking changes that require updates to a configuration.